spec-init is the SpecSheriff skill that sets a repository up for the plugin, and it is meant for use when a project takes up the method of spec-anchored development. The setup covers four items: the repository's git hooks, the plugin declared for every clone, its settings, and its own guidelines naming the owner. SpecSheriff is listed in the Claude marketplace.